On Monday morning, a finance analyst found no weekly summary in her inbox. The on-call engineer needed to learn whether the agent behind it had been halted and, if so, why.

For a Claude Managed Agents deployment, which is a configured instance of an agent, the Anthropic Terraform provider's `anthropic_beta_deployment` data source has a read-only attribute called `paused_reason`. It says why the deployment is paused and has two nested variants, `error` and `manual`. The attribute is tied to `status`: it is non-null exactly when `status` is `paused`, and null otherwise. A null value therefore tells the engineer that the deployment isn't paused, and a non-null value means that it is. He outputs both attributes together:

```hcl
data "anthropic_beta_deployment" "weekly" {
  deployment_id = var.deployment_id
}

output "status" {
  value = data.anthropic_beta_deployment.weekly.status
}

output "why_paused" {
  value = data.anthropic_beta_deployment.weekly.paused_reason
}
```